Midway through planning a Zion itinerary, a travel blogger switches the model in the header and finds himself in a fresh, empty trip. He wonders why the conversation couldn't continue.

In Claude Managed Agents, vaults (the containers for credentials) and the model both attach at `sessions.create`. A different vault or a different model means a new session, so the picker in the road trip planner quickstart from anthropics/claude-quickstarts starts a new trip:

```ts
client.beta.sessions.create({
  agent: { type: "agent_with_overrides", id: agentId, model: "claude-opus-5" },
  // ...
});
```

One related change does work mid-session: a credential in a vault that a running session already holds can be updated without starting over.